The address `mcp.windsor.ai` is where one Claude marketplace plugin's connector points. That plugin is made for asking Claude about website traffic and organic search traffic by way of Windsor.ai, and it is called Windsor.ai for Web Analytics. The connector bundled with it carries a slightly different name: Windsor Web Analytics.